**Q: A colleague told me the scorecard in Anthropic's interview-prep skill has four rating levels, each spelled out in words. Is that accurate?**

Your colleague has it right. The scorecard in the interview-prep skill, which belongs to the human-resources plugin in anthropics/knowledge-work-plugins, rates each competency on a consistent scale of 1-4. The skill also asks for "clear descriptions of what each level looks like," so the numbers come with written definitions. Ratings are given per competency, such as communication or leadership. This matches one of the skill's design principles, which is to use rubrics rather than gut feelings.